**Q: I figured `forceLoginMethod` was enforced everywhere someone can log in to Claude Code. Is that true for `/login` in the terminal as well?**

Not necessarily. `forceLoginMethod` is the setting that restricts which kind of account people log in with, and the login paths treat it differently.

Four of them apply the restriction: the Claude Code VS Code extension, the Agent SDK, `claude setup-token`, and `/install-github-app`.

The terminal's interactive login screen is the exception. That screen, which people reach by running `/login` or during first-run onboarding, can pre-select the method you configured without enforcing it. Don't treat the pre-selected option on that screen as proof that the restriction is being enforced there.